The fallback markdown table, which the claude-api skill uses for eval results when neither `node` nor `bun` is installed, shows the case, its split, and each variant's mean of the primary metric. A variant is one version of the Claude app, such as `baseline` or `v2`. Each mean is taken only over reps (repeated runs of a case) whose status is ok. The values are computed from `results.jsonl` and match what `trajectory/scores.tsv` would hold.